`migration/cost-log.tsv` receives one timestamped line when Claude finishes the Claude Code Migration Kit's 00b judge-setup prompt. If the file is absent, Claude creates it with this header:

```
step\ttimestamp\twall_clock_min\ttokens\tsubagents\tmodel
```

Rows are plain tab-separated values without `key=` prefixes, holding real values where available and `unknown` where not. The prompt gives this valid row, noting that the step number and values vary while the format doesn't:

```
3	2026-06-11T14:02Z	21	2035336	35	claude-sonnet-4-6
```